Amara is building an internal admin command in Go. It must register a new key record with her Anthropic organization, read it back later, and edit it, and she is unsure whether each step yields a different type.

For external keys, the Anthropic Go SDK keeps the type the same. In the beta service `client.Beta.Organization.ExternalKeys`, `New` sends POST /v1/organizations/external_keys, `Get` sends GET /v1/organizations/external_keys/{external_key_id}, and `Update` sends POST to that same ID path. All three return `*anthropic.BetaExternalKey` and an error. `Get` needs only the ID, while `New` and `Update` each have their own params struct. In the example, `client` is the SDK client and `ctx` is a `context.Context`.

```go
var create anthropic.BetaOrganizationExternalKeyNewParams
key, err := client.Beta.Organization.ExternalKeys.New(ctx, create)

key, err = client.Beta.Organization.ExternalKeys.Get(ctx, externalKeyID)

var change anthropic.BetaOrganizationExternalKeyUpdateParams
key, err = client.Beta.Organization.ExternalKeys.Update(ctx, externalKeyID, change)
```